Blocking only `bitbucket.org` in the Claude Code sandbox leaves Bitbucket Cloud's SSH host, `ssh.bitbucket.org`, unblocked by that entry. Adding `*.bitbucket.org` next to the plain name extends the block to the subdomains. The fully qualified spelling is interchangeable with the plain one: `example.com.` with its final dot and `example.com` without it stop identical connections. These entries belong in `sandbox.network.deniedDomains`.